Pausing an agent on a self-hosted Claude Managed Agents server usually finishes within 30 seconds, moving from `pausing` to `paused`. The field that holds this value is the agent's `status.type`. It first appears in the response to the pause request, which is the agent itself, shortened here:

```json
{
  "id": "agent_local_011CYm1BLqPXpQRk5khsSXrs",
  "type": "agent",
  "status": {
    "type": "pausing",
    "paused_reason": {
      "type": "manual",
      "paused_by": { "type": "api_actor", "api_key_id": "server" },
      "paused_at": "2026-11-30T19:47:31.371070Z"
    }
  }
}
```